# Exercises with solutions: model gateway settings in self-hosted Claude Managed Agents

Each exercise assumes a self-hosted Claude Managed Agents server with `inference.provider: gateway`.

**1. A gateway accepts Microsoft Entra ID tokens. Name the credential settings.**

Set `inference.credentials.supplier: azure`, then the required `inference.credentials.azure.scope` (`CMA_INFERENCE__CREDENTIALS__AZURE__SCOPE`). Its value is the application ID URI or the application ID of the gateway's app registration, followed by `/.default`.

**2. The format is `bedrock-invoke` and the URL is `https://gateway.example.com/{model}/invoke`. Where does a streamed call go?**

With defaults, none is sent, because `inference.gateway.streaming` is `false` for this format. Once it is on, the call goes to `https://gateway.example.com/{model}/invoke-with-response-stream`, with the model ID where `{model}` stands.

**3. With `supplier: oauth_exchange`, the callback that returns signed assertions expects a client certificate. What changes if it expects a bearer token?**

For a certificate, set `inference.credentials.assertion.auth.type` to `mtls`, and give `cert_file` and `key_file`, the paths of the certificate and its private key. For a bearer token, use `bearer_file` and give `token_file`, the path of the file that holds the token.

**4. A token endpoint's response gives an `expires_in` of ten minutes, and the token's `exp` claim is an hour away. What lifetime does the server use?**

Ten minutes under the default `inference.credentials.exchange.expiry: expires_in`, which takes the earlier of the two. Under `jwt_exp` only the claim counts, so the lifetime is an hour.

**5. Which gateway settings have no environment variable?**

`inference.gateway.model_map`, `inference.credentials.exchange.params` (up to 16 extra request parameters), and `inference.credentials.exchange.headers` are file only. Every value in `model_map` and `exchange.headers` should be quoted, as for `inference.headers`.